**Q: Same Claude skill, different output in Cowork and in Excel. Bug?**

No, that's intended. Claude adapts a skill to the surface it's running in, meaning the app where you're working. A research skill may produce a Word document in Cowork but detailed data breakdowns in the Claude for Excel add-in. Some skills may also work better on one surface than on others.

The app you have open doesn't always have to be the one that does the work. If you let Claude work across apps, Claude can orchestrate another app to apply the skill.